**If I turn on the subprocess scrub in Claude Code, every secret in my environment is hidden from Bash commands, right?**

Not every one. Setting `CLAUDE_CODE_SUBPROCESS_ENV_SCRUB` to `1` strips credentials from the environments of subprocesses that Claude Code starts, such as Bash commands, hooks, and stdio MCP servers. The scrub identifies a credential either by its variable name or by its value. However, it leaves GitHub tokens and proxy settings in place, so those still reach the subprocesses.

```bash
export CLAUDE_CODE_SUBPROCESS_ENV_SCRUB=1
claude
```

If you use `claude-code-action`, it sets this variable automatically when `allowed_non_write_users` is configured, so you don't have to add it by hand in that case.